An upgrade from Claude Max to Claude Ultra is charged on a prorated basis for the remainder of the current billing cycle. Monthly credits for the Claude API, which both plans include, follow a similar pattern: a subscriber who has claimed them receives prorated credits right away, then the higher amount in each later billing cycle. Subscriptions bought through Google Play work differently, with the full price of the new plan charged at upgrade.